# Briefing: who can approve what in Claude Code (2.1.196 to 2.1.200)

Four changes to Claude Code across these versions concern permission and the user's consent.

**A repository's self-approval does not start servers during listing.** A repository can define MCP servers in `.mcp.json`, and it could self-approve them through a committed `.claude/settings.json`. A security change in 2.1.196 stopped `claude mcp list` and `claude mcp get` from spawning servers approved in that way. In an untrusted workspace, the output shows `⏸ Pending approval`.

**An agent's message is direction, not consent.** In 2.1.198, subagents (agents launched by another agent to do delegated work) began treating messages from their launching agent as normal task direction. The limit stayed in place: no agent's message is ever treated as the user's approval.

**Questions wait for an answer.** Claude Code 2.1.200 changed `AskUserQuestion` dialogs so that they do not auto-continue by default. A user who wants an idle timeout has to opt into one through `/config`.

**The standard permission mode has a new name.** Version 2.1.200 also changed the "default" permission mode to "Manual" in the CLI, `--help`, VS Code and JetBrains. The value `default` is still accepted, and `manual` works alongside it. On the command line:

```bash
claude --permission-mode manual
```

As a setting:

```
"defaultMode": "manual"
```